**The connection went away in the middle of a turn**

A network fault cuts a client off while its Claude Managed Agents session, created with async tools, is partway through a turn. The same thing can happen with no fault at all, as the server may end a stream that has been quiet for several minutes. Both cases get one response. The client connects again, and does so as often as needed until the turn ends. Whatever happened during the gap is recovered by reading the session's history.